An Agent Skill directory on Claude Platform can take several shapes. `skills/nda-review/` contains only `SKILL.md`, the main instruction file. `skills/bigquery/` adds two Markdown references, `datasources.md` and `rules.md`. `skills/pdf/` combines references with code: `forms.md`, `reference.md` and `extract_fields.py`. `skills/docx/` uses a subdirectory, `skills/docx/ooxml/`, for `spec.md` and `editing.md`. A `scripts/` folder, like the one that holds `fill_form.py` in the `pdf-processing/` Skill, is another way to use a subdirectory.